**Why files open in a different editor group from the Claude Code tab**

In VS Code, files you open land in another editor group, away from a Claude Code conversation's tab, when the group holding that tab is locked. The Claude Code extension applies the lock whenever a conversation's tab opens in a new editor group. Any group locked so far has to be unlocked by you. To keep the extension from locking the new groups it would otherwise lock, turn off its `lockEditorGroups` setting.